**`client.messages.create()` with a tool, in Python**

`client.messages.create()` sends a request to the Claude API, and it becomes a tool-enabled request when it includes `tools`, a list of JSON schemas describing functions that Claude can call. The example builds a `messages` list with one user message and passes four arguments: `model` (a variable holding the model name), `max_tokens=1000`, `messages`, and `tools`. The variable `get_current_datetime_schema` is the JSON schema that describes the tool.

```python
messages = []
messages.append({
    "role": "user",
    "content": "What is the exact time, formatted as HH:MM:SS?"
})

response = client.messages.create(
    model=model,
    max_tokens=1000,
    messages=messages,
    tools=[get_current_datetime_schema],
)
```